Prompt chaining, the practice of dividing a complex task into smaller subtasks and sending Claude one prompt for each, has a specific payoff: it reduces inconsistency errors across scaled workflows. The reduction comes from the narrow scope of each step, since every prompt sent through the Claude API deals with one subtask and nothing else.